`"disabled"` is the thinking type that switches thinking off on Claude Haiku 5.5, where adaptive thinking is otherwise on by default:

```json
"thinking": {"type": "disabled"}
```

The setting is available at `high` effort or below. It isn't the preferred way to gain speed or cut cost. The `effort` parameter is the better control for trading response quality against speed and cost on this model.